**Q: Setup for the Claude Cookbook customer service agent: what do I install, and which model?**

One package is installed, the `anthropic` Python library. The Claude Cookbook customer service agent recipe (published April 3, 2024) installs it, creates a Claude API client and stores the model name in a constant:

```python
%pip install anthropic

import anthropic

client = anthropic.Client()
MODEL_NAME = "claude-opus-5-5"
```

The `client` object is what the chatbot later uses to call `client.messages.create`, and `MODEL_NAME` is passed as the `model` argument on those calls. The model that the recipe's code targets is `claude-opus-5-5`.